**If I disconnect our Slack workspace from Claude Tag, what actually gets wiped?**

When an Owner disconnects a workspace from Claude Tag, Anthropic deletes that workspace's sessions and transcripts, including members' direct-message conversations there. Its channel, workspace, and direct-message memory goes too, along with the routines (scheduled or run-once tasks) set up in its channels and the artifacts published from them. The workspace's scopes, meaning its workspace and channel settings with their instructions and bundle bindings, are deleted, and so are the links between members' Slack and Claude accounts.

Two exceptions apply. On Enterprise Grid, account links stay while another workspace in that Grid, or the Grid itself, is still connected to your organization. Also, pairing the same workspace to the same organization again within a few minutes can cancel the deletion.